`DROP DATABASE` and `CREATE DATABASE` are what a successful backup load prints in a Docker Compose restore of self-hosted Claude Managed Agents, with no error after them. The load command drops the second database (the one ending in `_restored`) if it exists, creates it, and then runs `pg_restore`. If you get an error, fix its cause and run the command again.